**Where `session.thread_status_*` events are emitted**

The `session.thread_status_*` events of Managed Agents (beta, Claude API) are `session.thread_status_running`, `session.thread_status_idle`, `session.thread_status_terminated` and `session.thread_status_rescheduled`. Each is emitted on the stream of the thread whose status changed. When that thread is a child thread, the event is also cross-posted to the session's primary stream. The `session_thread_id` field, a public `sthr_` ID, tells a reader of either stream which thread the status belongs to.